**Q: We haven't connected any research tools. I gather policy-diff will warn us when it can't confirm a rule is still live. Is that so?**

Yes. If a rule shows a red flag and no tools are connected to verify it, the policy-diff skill in Anthropic's regulatory-legal plugin tells Claude to emit this banner above the header, before any content:

```
⚠️ RULE STATUS UNVERIFIED — I could not confirm this rule is currently in force. Final rules are frequently stayed, enjoined, delayed, or rescinded after publication. Do not treat any compliance date below as binding until you confirm the rule's status at the Federal Register docket or with outside counsel.
```

Every due date in the output also gets the tag `[due date per published rule — status unverified]`.